**Guessing the string from the feature's name**

Sprint notes for a chess-coaching app ask a developer to try one of Claude's preview features in the TypeScript back end. He knows its everyday name, so he builds an identifier by putting hyphens between the words and hopes that it matches.

The feature is context editing, a Claude API beta, and its beta header is worded differently from its name. The exact value is `context-management-2025-06-27`, with "management" in the middle and a date at the end. In the Anthropic TypeScript SDK, it goes in the `betas` array of `client.beta.messages.create()`, next to `model`, `max_tokens` and `messages`:

```typescript
const client = new Anthropic();
const response = await client.beta.messages.create({
  model: "claude-opus-5-6",
  max_tokens: 1024,
  messages: [{ role: "user", content: "Explain why my knight move was weak" }],
  betas: ["context-management-2025-06-27"]
});
```